An events coordinator asks her web team to place the company's webinar page inside a frame on a partner's site, so that attendees never leave that site. The team lead wants to know whether this could hurt the meeting experience.

It could. The Zoom Meeting SDK Web reference in the partner-built Zoom plugin for Claude, found in the anthropics/knowledge-work-plugins GitHub repository, advises against embedding the app in contexts that break cross-origin isolation, and it names some iframes and proxies as examples. Cross-origin isolation is the state that the browser reports as `crossOriginIsolated === true`. The reference ties its absence to many gallery view and performance issues.

The warning applies to some iframes and proxies, not to every one. The team lead can load the embedded version and read `window.crossOriginIsolated` in the DevTools console. For features that depend on SharedArrayBuffer, the value should be `true`.